The vidIQ connector for Claude includes content-creation workflows alongside its research features. Its Claude marketplace listing says that Claude can use it to generate titles, scripts, clips and comment-reply drafts. The listing also names three media tasks: finding stock B-roll, composing and editing media, and rendering motion graphics. Replies to comments are described there as drafts.